The CargoAi listing in the Claude marketplace provides six tools. They are `track_shipment`, `search_rates`, `airline_contact`, `gha_information`, `subscribe_shipment` and `unsubscribe_shipment`. These tools belong to a plugin whose stated purpose is letting users browse rates and track air cargo directly from Claude.